**What counts as a conflict, deletions included**

A conflict is a state of one memory in a Claude Managed Agents self-hosted sandbox (beta): since the previous sync, the copy in the memory store has changed and so has the file in the sandbox. The reference point is the last time the worker synced, not the start of the session. Deletion is counted as a change, so editing on one side and removing on the other also qualifies. For `read_write` stores, the worker resolves the conflict when it next syncs.